**Q: We buy everything through Amazon Bedrock. With Claude Managed Agents there, do the agent's tools execute in an Anthropic container, and whose setup guide should I be reading?**

Read AWS's documentation, because the arrangement on Amazon Bedrock is different. Claude Managed Agents is in beta on Bedrock, and AWS is the party that operates the service. The agent's built-in tools run in one of two places: your own AWS account or your own machine. AWS's instructions cover how to set that up. Take care with the similar name Claude Platform on AWS, which is a separate offering where Anthropic, not AWS, operates the Claude Managed Agents service.